The first dozen customers of a telecom field-technician assistant were signed up weeks before anyone built the notification receiver. Now those early accounts show outdated approval states, while newer ones look right.

For a platform offering Enterprise Frontier Safeguards (EFS) on Claude Platform, a status change that happens before the webhook endpoint is registered yields no `user_profile.program_status_updated` event. Two similar gaps stay open after launch: a change made while the endpoint is disabled, and a change whose last delivery retry fails. In each case the platform never hears about it.

Webhooks therefore need a scheduled check behind them. The job goes through the platform's customers, calls `GET /v1/user_profiles/{id}` for each user profile, and stores what `programs.efs` reports. Its first run corrects the early accounts. It has to retrieve profiles individually, because listing them returns `programs.efs` as `null`.